**Deny or send an error?**

Whether a custom tool call has been confirmed decides how you end it early in Claude Managed Agents (beta, async tools). A call still waiting for your confirmation is denied, and no result is sent. Otherwise, halt the work in your code first. After that, tell the agent that the call was stopped and whether the outcome is known. That text goes in a `user.custom_tool_result` event whose `is_error` field is `true`, named `isError` in Java and PHP and `IsError` in C# and Go.